A team that has Claude run only Python in Anthropic's sandbox can upgrade its tool version without reworking that workflow. Python execution that worked under the legacy tool type `code_execution_20250522` behaves just as it did, which is the backward compatibility offered by `code_execution_20250825` and later versions of the Claude API code execution tool. Programmatic response parsing is a separate matter to check, because the result types are new.